**Q: If I hit cancel on Claude Pro today, do I lose access right away? I paid for this billing period last week and was planning to wait until the final day so I don't waste it.**

You don't need to wait. When you cancel a Claude Pro, Max, or Ultra subscription, the cancellation takes effect at the end of your current billing period, and you can keep using the paid plan until then. Cancelling today leaves you with Pro for the rest of the period you already paid for. Waiting until the final day is the riskier choice, because you should cancel at least 24 hours before your next billing date to avoid being charged for the following period.